# Design note: one event logger for several Python Agent SDK hooks

**Goal.** Write a single callback that records five hook events from the Python Agent SDK (`claude-agent-sdk`). Every hook input has a `hook_event_name`, so the logger branches on it and picks fields from the matching input type.

**`SubagentStart`.** `SubagentStartHookInput` contributes only `agent_id` and `agent_type` besides the event name and the `BaseHookInput` fields. Both are guaranteed, so the logger indexes them directly.

**`PermissionRequest`.** This event lets a hook deal with permission decisions programmatically, though the logger only observes it. `tool_name` and `tool_input` are always in `PermissionRequestHookInput`. Here `agent_id` and `agent_type` are optional and appear when the hook fires within a subagent. The CLI's suggested permission updates, `permission_suggestions`, are optional as well.

**`PreCompact`.** `PreCompactHookInput` reports the cause of the compaction in `trigger` (`"manual"` or `"auto"`). `custom_instructions` is a required key whose value is a string or `None`.

**`Notification`.** `NotificationHookInput` guarantees `message` and `notification_type`, while `title` may be absent.

**`SubagentStop`.** The optional lists `background_tasks` (`list[BackgroundTaskSummary]`, background work in flight) and `session_crons` (`list[SessionCronSummary]`, scheduled tasks scoped to the session) describe the parent session. The log labels them accordingly.

```python
async def log_event(input_data, tool_use_id, context):
    event = input_data["hook_event_name"]
    if event == "SubagentStart":
        print(event, input_data["agent_id"], input_data["agent_type"])
    elif event == "PermissionRequest":
        print(event, input_data["tool_name"], input_data.get("agent_id"))
    elif event == "PreCompact":
        print(event, input_data["trigger"], input_data["custom_instructions"])
    elif event == "Notification":
        print(event, input_data.get("title"), input_data["message"])
    elif event == "SubagentStop":
        print(event,
              "parent tasks:", len(input_data.get("background_tasks", [])),
              "parent crons:", len(input_data.get("session_crons", [])))
    return {}
```